**Q: How do I point the MCP Inspector at a Python server on my laptop? Do I start the server first?**

You don't start it yourself. For a local MCP server, you hand the MCP Inspector the command that launches the server. The Inspector then starts the server and talks to it over MCP, the same way Claude Code does. With a Python server, that launch command is `python` followed by the path to the server's file:

```bash
npx @modelcontextprotocol/inspector python path/to/server.py
```

Run this inside the virtual environment where you installed the MCP Python SDK. By default the Inspector opens in a web browser, where you can list the server's tools and call them.